`ant apply` walks the directory it is given. It also writes `claude-lock.json` beside the first directory it is run from and finds that file again from any directory below it. These two behaviors are why the Claude Managed Agents self-hosted webhook demos in Anthropic's claude-quickstarts repository keep their resource files in their own `webhook-demo/` directory. Running the command in the parent `self-hosted-sandboxes` directory would also create the four poller demos' resources, and the lockfile there would capture their IDs where their `start.sh` does not look.